**Q: Choosing between the AWS and Google Cloud platforms, and I want Claude Mythos 5.2 in my advisor setup. Does it matter which one I pick?**

It does. Claude Models on Google Cloud (Anthropic managed) lists Claude Mythos 5.2 for the advisor tool, along with Claude Mythos 5.1 and Claude Mythos 5, through the Messages API in beta. Claude Platform on AWS lists no Mythos models for the advisor tool, on either the Messages API or Managed Agents.

The advisor tool is the feature where a faster executor model consults a higher-intelligence advisor model while generating. Before you commit to Google Cloud, note two limits there: the tool is listed for the Messages API only, and Claude Mythos Preview is absent from its model list. Requests need the beta header `advisor-tool-2026-03-01`.